Tool use in the Claude API is how Claude obtains fresh or external data. Current prices, today's weather and the contents of a database are typical cases. The rule is general: anything that lies outside the model's training data, or that is specific to the developer's own system, needs a tool to fetch it. The tool runs the lookup, and its result flows back into the conversation for the model to use.